**The Java builder's types are stricter than what I want to try. How can I hand a known Claude API body field a differently shaped value, say a string where a list is expected?**

Keep using that field's own builder method, but pass it a `JsonValue`. The Anthropic Java SDK allows this for a documented JSON body parameter or property whose desired value is undocumented or unsupported by the SDK. This illustration puts a string in place of the documented list of stop sequences:

```java
import com.anthropic.core.JsonValue;
import com.anthropic.models.messages.MessageCreateParams;
import com.anthropic.models.messages.Model;

MessageCreateParams params = MessageCreateParams.builder()
    .maxTokens(1024L)
    .addUserMessage("Hello, Claude")
    .model(Model.CLAUDE_OPUS_5_6)
    .stopSequences(JsonValue.from("STOP"))
    .build();
```

A Messages request has three exceptions: `model`, `maxTokens`, and a non-null `thinking` value. With those, `create()` and `createStreaming()` throw an `AnthropicInvalidDataException`.